Work that used to need several chats, whether research, documents or code, can be handled in one conversation by members of Claude's Team and Enterprise plans. The feature that provides this is the redesigned Claude projects experience, which Anthropic brought to those two plans as a beta in an announcement dated November 30, 2026.